A code-review startup has a fresh Google Cloud project for storing retained Claude prompts and responses. An engineer wants to create a bucket called `test-bucket` right away and rename it before launch.

For Enterprise Frontier Safeguards (EFS) on Claude models on Google Cloud (Google managed), in beta (Preview), two things come first. One is turning on three services in each project that will hold a bucket or an encryption key:

```bash
gcloud services enable \
  storage.googleapis.com cloudkms.googleapis.com iam.googleapis.com \
  --project=BUCKET_PROJECT_ID
```

If the key goes in a different project from the buckets, the engineer runs the command for both projects.

The other is settling the name. A bucket's name must be globally unique, and neither the name nor the location can be changed later, so the rename plan won't work. He should choose the final name before creating anything.